# Design note: a fixed model or a model family for Claude Tag

**Context.** Claude Tag is Claude in Slack. Its **Model** setting decides which model new channel sessions start on within a scope, where a scope is a channel, a workspace, or the entire organization.

**Where to set it.** The organization-wide value is the **Model** row on the main `claude.ai/admin-settings/claude-tag` page. A workspace or channel has its own value on the **General** tab of its page, which is found on the **Channels** tab under **Claude's access**.

**What the picker offers.** It lists the models the organization allows, Opus and Sonnet models among them. An individual member's own model access has no effect on that list. Model families appear as options too.

**Option A: a family.** The scope starts sessions on the newest model in that family that the organization allows. When the organization gets a newer one, the scope moves to it with no edit to the setting. This suits a team that wants upgrades as they arrive.

**Option B: a specific model.** This suits a team that wants sessions to stay on a model it picked. Set that model in the organization's **Model** row and avoid leaving the row unset. Every scope without an override then follows it.

**Combining the two.** A workspace or channel with no value of its own shows **Inherit** and takes its parent's model, and a channel's value beats its workspace's. An admin can therefore fix a specific model for the organization and give one experimental channel a family option. To check the outcome, read the line under the setting, which names the model the scope uses and the scope it came from.